**Command channel flow in the Zoom Video SDK**

The command channel flow, as the Zoom plugin's Windows example in Anthropic's knowledge-work-plugins repository lays it out, has a sending side and a receiving side. The sender first calls `getCmdChannel()` and then calls either `sendCommand()` or `sendCommandToAll()`. The receiver gets the message through the callback `onCommandReceived(sender, command)`, whose arguments are the sending participant and the command.

```cpp
m_cmdChannel = m_sdk->getCmdChannel();
ZoomVideoSDKErrors err = m_cmdChannel->sendCommand(user, command.c_str());
```